**Model Context Protocol: The Basic Architecture**

Model Context Protocol (MCP) is a communication layer that supplies Claude with context and tools. Its purpose is to spare developers from writing large amounts of tedious integration code when Claude needs to work with an outside service.

Two roles make up the basic architecture. The *MCP Client* is on the developer's side: it is the developer's own server. An *MCP Server* is what the client connects to, and it holds tools, prompts and resources. The relationship is not limited to one connection, since a single MCP Client can be connected to more than one MCP Server.

Each MCP Server stands in front of some outside service and acts as a specialized interface to it. The data or functionality is implemented by that service, and the MCP Server gives access to it. The tools, prompts and resources that the server offers are exposed in a standardized way.

This arrangement changes where two jobs are done: defining tools and executing them. Without MCP, both belong to the developer's server. MCP moves them to dedicated MCP servers that specialize in their service.

**Review questions**

1. *Which side is the MCP Client?* The developer's own server.
2. *What does an MCP Server contain?* Tools, prompts and resources.
3. *What burden moves to the MCP Server?* Tool definitions and tool execution.
4. *Who implements the underlying data or functionality?* The outside service.